**Q: I maintain a Ruby app that calls Claude through Anthropic's official Ruby SDK, and we want to move to version 2. I assumed the GitHub repo, anthropics/anthropic-sdk-ruby, would walk me through the upgrade itself. Am I looking in the wrong place?**

Yes, the steps are kept somewhere else. For upgrading the Anthropic Ruby SDK to version 2, the instructions are in the migration guide published in the Claude API docs. The migration note inside the anthropics/anthropic-sdk-ruby repository is only a one-line pointer: it tells you to follow that guide and lists no upgrade steps of its own. Open the Claude API docs, find the migration guide that the Ruby SDK's repository refers you to, and follow it to bring your app to version 2.